Picking a model, a transition style or a resolution, or deciding whether to approve, regenerate or cancel a Nano Banana edit, should be put to the user as a structured list of options and not as free-form prose. Claude's recommended option goes at the top with the label `(Recommended)`. The `quickdesign` skill, which guides Claude's use of QuickDesign's CLI, calls these moments choice gates and handles them with the `AskUserQuestion` tool.